**Q: New here. Claude said it started my dev server in the Code tab of Claude Desktop, but I don't see my app anywhere. Where is it, and what can I do with it?**

In a local session, find the server's card in the chat and click **Open**. That brings up the Browser pane, where your running app appears.

You can interact with the app directly in that pane. You can also watch Claude verify its own changes: it takes screenshots, inspects the DOM, clicks elements, fills forms, and fixes issues it finds. To start or stop a server, or to stop them all at once, use the **Dev servers** menu in the Browser pane's header. That menu isn't available in an SSH session.